Step 0 of `/claude-api cost-optimize`, the workflow for lowering Claude API spend, fixes three items before any cost lever is touched. The scope says which code is under review. The quality bar names the check that shows whether output quality has held. The baseline cost per task records what one completed task costs today. All three appear at the top of the report, although the baseline value may read "pending Step 1" at first. Answers come from the request and the repository where possible, and from the user otherwise.